Setting `web_tools.enabled` to `true` is the third of four steps that enable web tools on a self-hosted Claude Managed Agents server. First, check that the inference provider supports the tools you need. Second, if a model gateway is in use, have its owner confirm that it forwards both tool definitions unchanged to a provider that runs them. Third, edit the settings file:

```yaml
web_tools:
  enabled: true
```

Fourth, apply the change. Session text can then leave in search queries and fetched URLs, reaching the provider's search service and the sites that agents read.